To find out which files and project documents are attached to a particular project, and to obtain their IDs, a Claude Compliance API client sends one GET request with the project's ID in the path. Both attachment kinds come back from the same call, so files and documents do not need separate listings. The operation is named List project attachments, and its route is `GET /v1/compliance/apps/projects/{project_id}/attachments`.